**The agents view and finished agents**

The agents view in Claude Code was improved in version 2.1.341, released December 9, 2026. While the view is open, agents that have finished usually stay ready for up to 4 hours, where the earlier figure was one hour. The longer time is the usual case, not a guarantee, and it depends on the view being open.